**Q: Product keeps saying our Claude API assistant "feels slow." How do I turn that complaint into something I can measure?**

Measure latency per completed task, on the wait your users actually feel. Then name where that wait comes from with four measures:

1. **Time to first token:** how long after the request is sent the response starts, even if it starts with thinking.
2. **Time to first visible output:** how long until the first usable text or the start of a tool call.
3. **Time to finish:** how long until the response is complete. For an agent, the wait that matters is the whole task.
4. **Output speed:** tokens per second between the first token and the last, thinking included.

With these four numbers, "feels slow" becomes a specific finding, such as a late first text or a long overall task.